**What carries over from one Claude request to the next**

A conversation with Claude is built from a system prompt, a set of tools and a growing list of messages. Several Claude Platform features govern which parts of that material are reused, kept or condensed.

Prompt caching reuses a prompt prefix from a recent request to cut processing time and cost. With explicit cache breakpoints, you attach `cache_control` to individual content blocks and so decide exactly what gets cached. Automatic caching asks less of you: a single `cache_control` field at the top level of the request.

Thinking blocks, in which Claude reasons before answering, follow a rule called preserved thinking. A block from an earlier turn is used only when two conditions both hold. The current model must be able to read it, and everything ahead of it, meaning the system prompt, the tools and the earlier messages, must be unchanged.

Compaction condenses history into a summary. Threshold compaction happens by itself: once the conversation hits a token threshold, the API summarizes older context within the request. On-demand compaction, a Messages API feature, waits for your application to ask and then substitutes a summary written by Claude for the earlier messages. Its keep-tail form summarizes only the older turns and leaves the last few verbatim after the summary. Its background form lets the conversation proceed on the full history and swaps the summary in on arrival. Context editing, also in the Messages API, clears selected content such as old tool results or old thinking blocks.

Compaction and thinking intersect in one place. On models with preserved thinking, the thinking blocks in turns that you keep after on-demand compaction can remain valid. That validity depends on stated conditions, so it should not be assumed for every compaction.